An inline agent is one that a Claude Managed Agents coordinator (beta) defines itself and then delegates to, with no roster listing behind it. It runs on the coordinator's model and has all of the coordinator's tools. In a `multiagent_20261001` block the controlling setting, `subagents.inline_agents`, is on by default. A coordinator therefore stays limited to its listed agents only after the setting is disabled, as in this Python fragment:

```python
"subagents": {
    "type": "enabled",
    "predefined_agents": [reviewer.id],
    "inline_agents": {"type": "disabled"},
}
```